A tutoring startup's developer, Priya, is building a web app where each tutor links a personal Zoom account so the app can work with that tutor's own meetings. She has to pick an authentication method, and all Zoom REST API requests require OAuth 2.0.

The partner-built Zoom plugin for Claude, kept in Anthropic's knowledge-work-plugins GitHub repository, has an authentication-flows guide in its rest-api skill. That guide assigns her case to User OAuth, also called the Authorization Code flow, which is for apps that act on behalf of individual Zoom users. Each tutor goes through a consent step and grants permission. Server-to-Server OAuth, by contrast, involves no user interaction and suits backend automation, bots and integrations. With the Authorization Code flow, the access token lasts 1 hour and the refresh token is listed at 15 years.